The scope of the preserved-thinking conversation check on the Claude API is three request parameters: `system`, `tools` and `messages`. Parameters outside those three are ignored when replayed `thinking` blocks are matched to their conversation on models such as Claude Haiku 5.5 and Claude Fable 5.1; whether the current model can read a block is a separate model check. Inside `messages`, the check restarts at the last threshold compaction block, so earlier messages are ignored. The Python diff script `prefix_diff.py` says when it compared from such a block.